During a fantasy football draft, an assistant gets one strategy note from a more capable model and then re-sends that note with every later pick. The developer has been placing his reuse marker before the note, worried that the unreadable form it sometimes arrives in can't be reused.

The note is an `advisor_tool_result` block from the advisor tool (Claude Messages API, beta header `advisor-tool-2026-03-01`). On the side of the executor, the model doing the drafting, this block is cacheable like any other content block. A `cache_control` breakpoint placed after it in a later request hits.

Whether the client received `text` or `encrypted_content` makes no difference, since the executor's prompt always contains the plaintext advice. This executor-side layer is independent of the advisor-side cache, which is enabled separately with the `caching` field on the tool definition and covers the advisor model's own transcript.